**`linked_organization_spend_limit_reached` covers two causes**

`linked_organization_spend_limit_reached` is the Claude API error to consult for a 402 on a request sent with Linked billing, the Claude Platform OAuth beta that charges a linked customer's organization. The API can answer with that 402 when the billed organization's account holds nothing that's able to pay. Despite the wording of the name, the response leaves open whether a spend limit or a lack of credit was the reason.